**Design note: splitting internal markdown reports by section**

**Context.** The team is building a RAG (Retrieval Augmented Generation) pipeline in Python over internal reports. Every report is markdown and marks its sections with `##` headers. The reports must be divided into chunks, the units that are retrieved and placed in a prompt.

**Options.** The Claude Academy course "Claude with Amazon Bedrock" describes three main strategies. Size-based chunking produces strings of equal length. Structure-based chunking uses headers, paragraphs or sections as its dividing lines. Semantic-based chunking relies on NLP (natural language processing) techniques to gather related sentences or sections.

**Decision.** We will use section-based chunking, a form of the structure-based strategy. It performs excellently on structured documents, and on well-structured internal ones it can give better results than the alternatives. Cutting at headers yields chunks that follow the natural organization of each report.

**Implementation.** The course's function needs only a pattern and a split:

```python
import re

def chunk_by_section(document_text):
    pattern = r"\n## "
    return re.split(pattern, document_text)
```

The pattern matches a newline followed by two hash marks and a space, so the document is divided wherever a `##` header begins a new line. The function takes no size or overlap argument, and the length of a chunk is simply the length of its section.

**Constraint.** This approach needs guarantees about structure. It is unreliable for plain text files and for documents with inconsistent formatting, so the decision holds only while the reports keep their consistent headers.